A database password that contains `/`, `?`, `#`, or `%` without encoding can make a Postgres connection URL unparseable for the Claude apps gateway, and so can a URL with several hosts in it. The gateway then exits at boot. Versions before v2.1.290 report only `Invalid URL` or `URI error`, while later ones print `store.postgres_url in <path> is not a URL the gateway can read`. Keep `store.postgres_url` to a single host, and put the password in the separate `store.password` key of `gateway.yaml`.